**My Claude API response has a thinking block where `thinking` is `""`. I didn't set `display` to `"omitted"`. Is the block corrupt?**

No, an empty string there is legitimate. The `thinking` field, which carries the readable text of a thinking block, may be empty under every `display` value, not only `"omitted"`. What decides validity is the `signature` field: a block with empty text is still a valid block if it has a signature. A validation step that rejects or filters out blocks because their text is blank would therefore discard good blocks. Keep the block in the assistant message, and return it unchanged when you send the response's `content` back in `messages`.